A skincare seller asks Claude to put her serum bottle into a creator's hand in a photo and then animate it. She is working in auto mode and expects both steps to run back to back.

They don't. The `quickdesign` skill, Claude's guide to the `quickdesign` media CLI, sets a gate between them: Claude shows the Nano Banana image edit and waits for her visual approval before feeding it into the Seedance 2.0 R2V video model. This gate does not compress in auto mode.

Cost is the reason. The skill puts a Banana edit at about 12 credits and a Seedance video at about 250-500 credits, and it says that a wrong reference auto-chained, meaning passed on without a check, burns 50× the cost. The seller looks at the edited photo first, and video generation waits for her approval.